Status 403 is the response a Claude Managed Agents (beta) cloud sandbox gets when one of its requests is refused because the destination host is not allowed. This applies to requests on port 80 or port 443. The response names the blocked host, which tells you which destination the environment's `networking` settings rejected. Under `limited` networking, the hosts a sandbox may reach are listed in `allowed_hosts`.